The clinical-trial-protocol skill in Anthropic's anthropics/healthcare GitHub repository finishes its Research Only mode by building a summary. Once Step 1 completes successfully, Claude is told to read two waypoint files, the skill's stored working data: `waypoints/intervention_metadata.json` for the intervention details and `waypoints/01_clinical_research_summary.json` for the research findings. From them it creates a comprehensive, formatted markdown research summary and writes it to `waypoints/research_summary.md`.